Each workspace created for zero data retention (ZDR) traffic separation on the Claude API gets tested with one request, both the workspace for eligible customers and the 30-day retention workspace for the rest. Pick a model without a data retention requirement if ZDR access isn't on yet. The test passes when the ID of the workspace you meant to use appears in the `anthropic-workspace-id` response header.